The developer of a chess-coaching app on Claude Fable 5.1 improves the prompt weekly and wants to know when running conversations may pick up new wording. One idea is to refresh it whenever the app falls back to another model.

Preserved thinking on the Claude API checks that the record before each replayed `thinking` block is unchanged. Only three declared boundaries permit re-rendering `system` and `tools`: a new conversation, a reset that the user invokes, and a request after compaction that sends no thinking blocks.

A model switch is absent from that list. A re-render that persists into later Claude Fable 5.1 requests meets blocks minted under the old text and breaks the check. A fixed prompt per model can break it as well, when one checking model reads another's blocks: on 2026-12-16, in `"error"` mode, Claude Sonnet 5.5 to Claude Opus 5.5 returned a 400 on the switch.